**`org:admin` sign-in and Console Admin API keys share a prerequisite**

`org:admin` is the scope an access token needs for the Admin API, and a Console Admin API key (starting with `sk-ant-admin...`) is another credential the API accepts. In a Claude Console organization, both routes require the `admin` organization role: you need it to sign in with the `org:admin` scope, and you need it to create the Console Admin API key. Claude Enterprise organizations use an Enterprise Admin API key instead.